**Q: How do I write a setting for one chain in TRES, and how do I choose between the whole chain and a single wallet?**

Use the `setPlatformSettings` mutation of the TRES MCP GraphQL API. Its `platform` argument, the target blockchain or exchange, is required. The `internalAccountId` argument is optional: include it to scope the change to one wallet, or omit it for a platform-wide change. The mutation has patch semantics, meaning only the included fields are merged and existing values are preserved.

```graphql
mutation {
  setPlatformSettings(
    platform: ARBITRUM
    internalAccountId: 714128    # omit for platform-wide
    commitStrategy: FULL
    minLastSyncedAt: "2025-01-01T00:00:00+00:00"
  ) {
    settingsId
    platformSettings {
      commitStrategy
      minLastSyncedAt
    }
  }
}
```

The tres-settings-management skill in the TRES Finance plugin says to call `introspect("setPlatformSettings")` to discover all available arguments.